# `owner/*` entries compared with named repositories in Claude Tag Bundles

A Claude Tag Bundle holds a write access list and a read-only list of GitHub repositories, which the Claude Tag API (beta, Claude Enterprise organizations only) can replace. An entry can name one repository, such as `acme/api`, or use the `owner/*` form, such as `acme-labs/*`. The choice affects later edits.

Both forms depend on Claude's GitHub App. It is installed in a connected GitHub organization, and its installation sets which repositories it reaches. A repository can be added only if it sits in such an organization and the app reaches it.

**Coverage over time.** An `owner/*` entry includes everything the app reaches in that GitHub organization, now and later. A list of names does not grow when the app reaches more repositories.

**Removal.** A named repository is removed by sending its list without it, and an empty list clears all entries. A repository under `owner/*` is removed by swapping the wildcard for the repositories to keep. That swap counts as adding them, which organizations with restricted changes can't do, and future repositories are no longer covered. In either case, check first for access the removal leaves behind, for instance through another Bundle.

**Switching to read-only.** Moving a repository takes one update that carries both lists. This Python call makes the named entry `acme/api` read-only:

```python
client = anthropic.Anthropic()

result = client.beta.organization.claude_tag.bundles.repositories.update(
    "capp_011CZkZjLP1cWxj5EtMmdgbq",
    repositories=["acme-labs/*", "acme/web"],
    read_only_repositories=["acme/api", "acme/docs"],
)
```

Here `acme-labs/*` can stay, because it covers a different GitHub organization. The two lists may not overlap, so making a repository inside `acme-labs` read-only would also require replacing that wildcard entry.